Binaries for darwin, linux and windows all sit in one package, and the host picks among them through `platform_overrides`. This is how the Claude marketplace listing describes the packaging of the StackQL MCP Server, which it calls a "Multiplatform bundle". The plugin packaged this way is a SQL-native engine for cloud infrastructure queries and provisioning, served over the Model Context Protocol (MCP).